`messages_api`, `message_batches_api` and `managed_agents_api` are values for the `products[]` filter on both endpoints of Claude Platform's Usage and Cost Analytics API:

```
GET /v1/organizations/analytics/cost?products[]=messages_api
```

The filter returns rows attributed to the named products and nothing else. Rows lacking a product disappear, as does traffic attributed to a different product. Running the same read without the filter and comparing the two totals shows how much was excluded.